A support team lead at a furniture retailer spends mornings copying messages from the shared returns inbox into her own mailbox so that Claude can search them. The forwarding is unnecessary. The Microsoft 365 connector for Claude requests the delegated permission Mail.Read.Shared, which lets a user search any shared mailbox they already have delegate access to in Microsoft 365. That includes full access and folder-level delegation.

Nothing extra has to be configured beyond the standard Microsoft Entra admin consent and the delegate rights already set in Microsoft 365. "Delegated" means Claude acts as her and sees only what she can see. For Outlook the connector also requests MailboxFolder.Read for the folder structure, MailboxItem.Read for items in the mailbox, and MailboxSettings.Read for settings such as her timezone. She can connect her work account and ask Claude about the returns inbox directly.